**There are just three of us running a food pantry. I thought Claude's Team plan needed at least five people, so are we too small for the nonprofit deal?**

Three people is enough. The Claude Team plan at nonprofit pricing has a minimum of 2 seats, so organizations with fewer than five employees can use it. You would verify your nonprofit status through Goodstack, Anthropic's verification partner, which takes 2–3 minutes for Team plans.

If only one person needs Claude, individual users can access Claude Pro at $20/month. Good places to start either way are the AI fluency for nonprofits course and the use case library.